# Decision guide: Team or Enterprise for Claude Code

This guide compares the two organization plans for people who sign in to Claude Code with a claude.ai account. It does not cover sessions that use a cloud provider or an Anthropic Console API key.

**Either plan works if you need these.** Team and Enterprise both include the following, and the Pro, Max and Ultra plans include none of them:

- Code Review, PR Steward and Claude Approvals
- The analytics dashboard and contribution metrics
- Server-managed settings
- SSO (single sign-on)

An organization whose list ends here has no feature on it that forces the choice of Enterprise.

**Choose Enterprise if you need any of these.** Three items exist on no other subscription plan, Team included:

- The Enterprise Analytics API
- SCIM
- The Compliance API

Analytics is split across the two lists. Team gets the dashboard, while the Enterprise Analytics API is reserved for Enterprise.

**Treat Zero Data Retention as a separate step.** Enterprise is the only subscription plan on which Zero Data Retention is possible, but the standard Enterprise plan doesn't contain it. Anthropic has to enable it separately, and does so for qualified accounts.

**Know what Enterprise lacks.** Voice calls in Desktop, at claude.ai/code and in mobile cloud sessions are offered on Team, and on Pro, Max and Ultra as well, but not on Enterprise. Moving from Team to Enterprise removes them. Applying the HIPAA configuration to an Enterprise organization also turns off some plan features.